**Q: Is it true that the 20% win-rate target in the growth-pulse skill isn't meant to be taken as universal?**

True. In the default thresholds of the growth-pulse skill, part of Anthropic's small-business plugin, win rate (how often sales opportunities are won) is green at 20% or higher, yellow at 10% to 20%, and red below 10%. The green cutoff is marked "confirm with owner" because, in the thresholds file's words, "this varies enormously by industry." The file also says that a threshold still carrying that mark should produce a one-line note at the top of the first pulse, the skill's first report, so the owner knows to correct it.